Confirming that a plugin's skill made it into a Claude Agent SDK session takes one look at the system message whose subtype is `init`. Two things need to hold: the skill is listed, and it carries the right plugin namespace. Both can be verified in that message's `skills` list, which Python reads from `message.data`:

```python
import asyncio
from claude_agent_sdk import query, ClaudeAgentOptions, SystemMessage


async def main():
    options = ClaudeAgentOptions(plugins=[{"type": "local", "path": "./my-plugin"}])
    async for message in query(prompt="Hello", options=options):
        if isinstance(message, SystemMessage) and message.subtype == "init":
            print(message.data.get("skills"))


asyncio.run(main())
```